The `request-id` header comes back on every Claude API response and holds a value unique to that response, such as `req_018EeWyXxfu5pfWkrYcMdjWG`. When the response is an error, its body repeats the identifier in a field named `request_id`. Include the ID whenever you contact support about a specific request, because it helps resolve the issue quickly.